# Decision guide: where does a failure show up in the Python Agent SDK?

Failures reach Python Agent SDK code by different routes. Some are exceptions to catch, and others are values on a message or block to inspect. Start from what went wrong.

**The Claude Code CLI isn't installed or can't be located.** Catch `CLINotFoundError`. A handler for its parent class, `CLIConnectionError`, catches it as well. The default text is `"Claude Code not found"`, set through the constructor's `message` argument, and the optional `cli_path` argument gives the path to the CLI that was not found.

**A single-shot `query()` run ended on an error result.** Catch `ResultError`, available in Python Agent SDK 0.2.140 or later. Hitting a turn limit is one example of such a result.

**You want one handler for anything the SDK raises.** Catch `ClaudeSDKError`, the base exception class for all SDK errors and itself a subclass of `Exception`.

**A background task ended badly.** Background tasks include `run_in_background` Bash commands, Monitor watches and background subagents. Their end is announced by a `TaskNotificationMessage`, whose `status` reads `"completed"`, `"failed"` or `"stopped"`. Check it, then consult `summary` for the result and `output_file` for the path to the output:

```python
if isinstance(message, TaskNotificationMessage) and message.status != "completed":
    print(message.task_id, message.status, message.summary, message.output_file)
```

**A tool execution reported an error.** Look at `is_error` on the `ToolResultBlock`, the dataclass for tool execution results. The flag is typed `bool | None` and defaults to `None`. The block's `tool_use_id` is always present, while `content` can be a string, a list of dicts or `None`.